**Dear new teammate: four things that come first**

You asked what order to tackle self-hosted Claude Managed Agents in. Several steps depend on something else being in place, so here they are in sequence.

Access precedes everything. Our Claude Console organization already has it, so sign in to the Claude Console and switch to that organization. A company without access would ask its Anthropic account team.

Next, sort out which kind of stored credential a task needs. The server keeps vault credentials in a secret manager, which can be AWS Secrets Manager, Google Cloud Secret Manager, HashiCorp Vault, or Azure Key Vault. When an agent's commands must call a service, environment variable credentials leave only a placeholder in the sandbox, and the egress gateway supplies the real value in the agent's requests.

For agent identity, where the server signs short-lived tokens naming each agent, the key has to exist before the public keys can be exported. At the top of the extracted archive:

```bash
mkdir -m 700 agent-identity
openssl genpkey -algorithm RSA -pkeyopt rsa_keygen_bits:2048 -out agent-identity/signing-key.pem

CMA_AGENT_IDENTITY__ISSUER=https://agents.example.com \
CMA_AGENT_IDENTITY__KEY_FILE=./agent-identity/signing-key.pem \
  ./cma-server export-issuer -out issuer-files
```

The public keys end up in `issuer-files/.well-known/`. Please ask whether this has been done already before trying it. Running these steps again can overwrite the key and publish another, after which receivers turn down our servers' tokens.

Finally, the receiver goes ahead of the agent. Get the MCP server or gateway to accept an agent's tokens, and only then let the agent send them. In the reverse order, the agent's calls can fail.